A family calling to ask where the caregiver was often gave a home care agency its first sign of a no-call, no-show. Clients who phoned overnight reached voicemail and waited until morning, while strained staff had to log each interaction, schedule change, and incident in the electronic medical record for audits and fraud prevention. Anthropic's case study describes these conditions as the state of agencies before Zingage, the AI agent platform for home care built on Claude.